**Is it safe to keep the old header on custom-role calls?**

Yes. After August 19, 2026, a group or custom-role request for a Claude Enterprise (claude.ai) organization was accepted unchanged if it still included the line below, although the line had become unnecessary.

```
anthropic-beta: ce-user-management-2026-07-13
```

The reason was that Admin API user management for Claude Enterprise, spanning custom roles, groups, invites, and members, left beta on that date.